Fifty thousand input tokens is the earliest point at which the Claude Messages API can be told to summarize a conversation automatically; a smaller number is not allowed. Unless you specify otherwise, it waits for 150,000. The lowest permitted setting looks like this in Python:

```python
edit = {
    "type": "compact_20260112",
    "trigger": {"type": "input_tokens", "value": 50000},
}
```

That number is the `trigger` of threshold compaction, a beta feature that needs the `compact-2026-01-12` header.